**Telling whether a Managed Agents agent has been modified**

A newly created agent carries the number 1, and modifying the agent raises that number. A value above 1 therefore shows that the agent has changed since creation. The agent object from the Claude API's beta `POST /v1/agents` endpoint (header value `managed-agents-2026-04-01`) exposes this int32 counter as `version`, and it also has an RFC 3339 timestamp named `updated_at`. An example fragment:

```json
{ "updated_at": "2026-03-15T10:00:00Z", "version": 1 }
```